**Q: My JSON from `claude-opus-5` sometimes just stops mid-sentence, even though I'm sending a schema. What's going on?**

Look at `stop_reason` in the Claude API response; if it is `max_tokens`, Claude reached the limit in your request. The `max_tokens` parameter caps how much Claude can think and write. A structured outputs schema, sent in `output_config`, doesn't prevent the cutoff. If Claude Opus 5 reaches the limit midway through a repair ticket, you get something like:

```
{
  "unit": "4B",
  "trade": "plumbing",
  "urgent": true,
  "summary": "The pipe under the
```

The API doesn't return an error for a cut-off reply, so your code has to check. When `stop_reason` is `max_tokens`, try again with a higher limit, for example 16000 after a first attempt at 4000.